A cleanup script deletes the transcripts of held-out questions after each eval of a knitting-pattern explainer. Its author reasons that what is not on disk cannot influence the next prompt edit.

Eval hill-climbing on a Claude-powered app protects held-out data at a different point. Cases are split into train cases, which are read while iterating, and test cases, which measure the result. The run saves a transcript for every case, test cases included, as `vN/traces/<id>_rep<k>.json`, with `vN/` being the round's folder and k the repetition. The report and the final before/after pairs need those test traces, so deleting them removes required material. The wall stands at hand-off: the Analyze step, which proposes the next change, passes along only the train files. The author removes the cleanup script and filters the hand-off instead.